`anthropic-version` and `anthropic-beta` are the two optional headers of Get Federation Rule, the beta Claude API endpoint at `GET /v1/organizations/federation_rules/{federation_rule_id}`. The first takes a string, as in this example:

```
anthropic-version: 2026-10-21
```

The second takes an array of AnthropicBeta values. Both may be left off a request. Authentication is a separate matter and is mandatory: the endpoint requires an OAuth access token with the `org:admin` scope and does not accept Admin API keys.